# How to keep your own /ship or /steward command in Claude Code

Claude Code includes a built-in `/ship`, which opens a pull request and keeps following up on it, and a built-in `/steward`, which follows up on a pull request that's already open. If you had already created a skill or command under either name, the built-in version overrides it. Renaming isn't required, because you can switch the built-in versions off in settings.

1. **Clear any override aimed at your own command.** Look under `skillOverrides` in your settings files, and delete an entry such as `"ship": "off"`. That entry turns off your command, which is the one you want to keep.

2. **Turn off the built-in side.** Pick one of two settings.

   To disable only `/ship`, use the name that the built-in command has in settings, `ship-local`. This needs Claude Code v2.1.333 or later:

   ```json
   {
     "skillOverrides": {
       "ship-local": "off"
     }
   }
   ```

   To disable `/ship` and `/steward` together, set the `CLAUDE_CODE_DISABLE_SHIP` environment variable through an `env` entry. This works in v2.1.331 or later:

   ```json
   {
     "env": {
       "CLAUDE_CODE_DISABLE_SHIP": "1"
     }
   }
   ```

3. **Restart Claude Code.**

4. **Confirm the result.** Type `/` at the Claude Code prompt and find your command in the list. Seeing its description, or its first line, tells you that it loaded.